**`wait_20261101` as a plain object in TypeScript and Ruby**

`wait_20261101` is the type of the wait tool, which must be declared in `tools` for async tools on the Claude Messages API. Claude calls it when it has nothing else to do or say until a slow tool's result arrives, and your application answers the call. The TypeScript and Ruby SDKs declare it as a plain object with `type`, `name` and `max_wait_seconds`.

```typescript
const tools: Anthropic.ToolUnion[] = [
  { type: "wait_20261101", name: "wait", max_wait_seconds: 600 },
];
```

```ruby
{type: "wait_20261101", name: "wait", max_wait_seconds: 600}
```